**Q: A colleague told me the Delinea Secret Server plugin for Claude does more than look up secrets, that it handles admin work and reporting too. Did I understand that correctly?**

You did. The plugin's Claude marketplace listing says that it can run SQL reports. On the administrative side, the listing names five things the plugin can manage: folders, users, groups, roles and access requests. These reporting and management functions appear alongside the plugin's other listed capability, finding and using secrets without exposing passwords. All of this is presented as working with Delinea Secret Server and the Delinea Platform from Claude.